**Worked example: a postdoc builds an experiments file with Claude**

This made-up case follows a postdoc who studies why some breast tumors stop responding to hormone therapy and is taking AI Fluency for Scientists (beta) on Claude Academy.

The course advises planning how you will collaborate with an AI, and deciding what data you are comfortable sharing, before you give it your work. The postdoc wrote those decisions into a "sharing rules" file. Later Claude interviewed them about their research, and they answered one question at a time, quickly and roughly (typing or speaking is fine), while staying inside those rules.

Claude had suggested five experiments earlier in the chat, meaning five things to try with Claude. The postdoc then sent:

```
Add a file called "experiments" to my folder, as a table with three columns: Experiment, Hypothesis and Results. Fill in the first two columns with the five experiments you gave me earlier in this conversation and the hypothesis for each, one experiment per row. Leave the Results column empty.

Tell me if any experiment needs material that my sharing rules say not to share, and suggest an openly available substitute.
```

Two of the five rows:

| Experiment | Hypothesis | Results |
|---|---|---|
| Have Claude list new papers on endocrine resistance every Monday. | Claude can keep me up to date by scanning journals I wouldn't otherwise look at. | |
| Have Claude write a script that matches image files to plate maps. | Claude can save me two hours of matching by hand in every experiment. | |

Results is blank because nothing has been tried yet. The postdoc adds an entry after each attempt.